# The Account Intelligence Agent: Purpose and Scenario

The Account Intelligence Agent is one of the breakout exercises in Anthropic's agent-sdk-workshop repository (anthropics/agent-sdk-workshop). Participants build a pre-renewal briefing agent. Before an account executive (AE) joins a renewal call, the agent reviews the account's usage, its interaction history and its risk signals, then tells the AE what they are walking into.

The exercise rests on one idea: an account can look healthy on the dashboard and still be in trouble. Account intelligence is good when it brings those signals to the surface.

## What the agent reads

Everything in the breakout is mock data, in three parts:

- account details;
- recent interaction history, made up of notes from quarterly business reviews (QBRs) and support touchpoints;
- a sales playbook knowledge base (KB) that covers churn signals, upsell triggers and competitive displacement.

## The four accounts

All four mock accounts have renewals coming up, and each stands for a different archetype.

| ID | Customer | Archetype |
|---|---|---|
| A-2201 | Pelledryn Data Sciences | Looks great on paper and renews in 30 days, but its interaction notes hold something worth finding |
| A-3340 | Azurite Clinical Networks | Obviously at risk, with declining usage and three support tickets in the last month |
| A-1908 | Glasswick Content Works | A rock-solid, multi-year customer where the open question is what to expand |
| A-4477 | Wireflint Data Systems | New-ish, quiet and on a small contract, so it is hard to read |

The accounts pose different questions. Glasswick's renewal is not in doubt, while Wireflint leaves the AE to choose among renewing, expanding and deciding that the account is not worth the time. Pelledryn is the account whose good appearance has to be checked against its notes.